For a test of her history-handling code, the developer of a furniture-assembly helper on Claude Fable 5.2 scripts a few chats. The replies arrive with hardly any reasoning attached, so the test has little to examine.

Preserved thinking in the Claude API checks replayed `thinking` blocks against the conversation that produced them, which means the captured assistant turns must hold those blocks. Two adjustments get them there. She can drive the conversations with tasks that need reasoning, such as working out which step was skipped from a list of leftover parts. She can also capture with `output_config.effort` raised, to `"max"` on Claude Fable 5.2.

Both adjustments apply to captures made specifically to test the application's code. Everything else in the request, including the `system` prompt, the `tools` and the way history is rebuilt, stays as production sends it.